**Zero is a legitimate value for my required integer. Will the Anthropic Go SDK strip it?**

No, it is sent. In the SDK's request structs, a required primitive such as an `int64` or a `string`, and likewise a required `time.Time`, has the struct tag `api:"required"` and no `omitzero`. Because `omitzero` is the tag that drops zero values during JSON encoding, these fields are serialized even at their zero value. With an illustrative `Point` type:

```go
Point: anthropic.Point{
	X: 0,                // required: serializes as 0
	Y: anthropic.Int(1), // optional: serializes as 1
},
```

This covers primitives and `time.Time` only. A required map, slice, string enum or other struct is tagged `omitzero` and is left out of the request when it holds its zero value.